Kofi builds a web app on a Mac and asks Claude Code to start the development server and run browser tests against it. With commands isolated, the server can't open its port, and Playwright fails to reach the system services it depends on.

Two macOS settings in Claude Code's sandbox, the feature that isolates Bash commands from the filesystem and network, address these symptoms. `sandbox.network.allowLocalBinding` lets sandboxed commands listen on network ports and connect to localhost, which is what the server and the tests need. `sandbox.network.allowMachLookup` lets sandboxed tools such as Playwright or the iOS Simulator reach their XPC services.

Kofi can place both keys in whichever settings file suits him: user (`~/.claude/settings.json`), project (`.claude/settings.json`), local (`.claude/settings.local.json`) or the managed settings an organization deploys.